**Q: `status_verified: false` on a gap item. Meaning?**

That marker comes from the policy-diff skill in the regulatory-legal plugin of Anthropic's claude-for-legal repository. It signals that Claude could not confirm that the rule behind the gap is currently in force. The skill treats rule-status uncertainty as something that must travel downstream, so when Claude hands such a gap to the `gap-surfacer` skill, it is told to mark the item this way:

```
status_verified: false
```

The purpose is to make sure that the item is never routed to an Overdue bucket on the strength of a published date alone.